A developer who wants Claude to compute answers by running code, through the Messages API, needs one tool definition holding two fields. The `type` field picks the tool version, such as `code_execution_20250825`, and the `name` field is `code_execution`. That definition switches on the code execution tool, Claude's sandbox for Bash commands and file operations. In the Python SDK it goes in the `tools` argument:

```python
client = anthropic.Anthropic()

response = client.messages.create(
    model="claude-opus-5-6",
    max_tokens=4096,
    messages=[{"role": "user", "content": "Compute the standard deviation of [2, 4, 6, 8]"}],
    tools=[{"type": "code_execution_20250825", "name": "code_execution"}],
)

print(response.to_json())
```